Building inspectors upload site photos and years of maintenance logs to an app that drafts a condition report. The developer has been chopping the logs into small pieces and running photos through a separate captioning step first.

Claude Sonnet 4.6 (`claude-sonnet-4-6`) can take both kinds of material directly, because it accepts text and images as input. Its context window is 1M tokens, so photos and logs that fit within that size can go together in one request. The report comes back as text, the model's only output type; it does not return an annotated photo or a drawing. On the synchronous Messages API, a Claude Sonnet 4.6 response is limited to 128K output tokens, which is the ceiling for the report's length. Claude Sonnet 4.6 is a legacy model, and the current Claude Sonnet 5.6 has the same 1M context window and 128K max output.